The Tableau plugin is a connector listed in the Claude marketplace at claude.com/marketplace/plugins/tableau-connector. Its maker is Tableau itself, as the listing's "Made by Tableau" credit shows. Tableau sums the plugin up with a one-line tagline, "Helping agents see and understand data." The listing offers an "Add to Claude" button and names the tools that the plugin provides, such as `query-datasource` and `get-view-image`.